Early adopters looking for coupons on software-as-a-service (SaaS) products are the audience named in the tagline of one Claude marketplace plugin. That plugin, which its listing calls a "Saas coupon marketplace for early adopters", is Dealpuffin. Users reach it from its page among the Claude marketplace plugins, where it can be added to Claude.